A backend developer maintains an agent built on the TypeScript Agent SDK. Months ago she added a block so the agent could not pull logs from long-running background jobs. After an upgrade, the agent quotes those logs anyway, and nothing in the console complains about her configuration.

Her block names `TaskOutput`, a tool that no longer exists. Claude Code v2.1.277 removed it, along with its `TaskOutputInput` type. `TaskOutput` used to retrieve output from a background task, whether that task was still running or had completed. Claude now opens the background task's output file with the `Read` tool.

Any `disallowedTools` entry or deny rule that still lists `TaskOutput` is ignored, and no warning appears, which explains the silence. She should delete the stale entry, remove references to `TaskOutputInput` from her code, and review how her rules treat `Read`, since that tool now does this job.